**One tunnel after several setup runs**

An operator unsure whether provisioning finished can run it again without ending up with a duplicate MCP tunnel. In the Docker Compose install for Claude Platform, where MCP tunnels are in research preview, whatever tunnel ID and CA already sit in `data/` get reused. This property is the idempotency of `setup init`, which `docker compose run --rm setup` invokes in the programmatic-access flow. Reuse of the CA holds while `data/` keeps its contents and `TUNNEL_ID` stays the same; otherwise a fresh CA is registered, and a tunnel may have only two active certificates.